Requesting a session directly does not recover one that a certain retention arrangement has kept out of the list. For such a local session (one run on a user's machine), the Compliance API omits it from list results, and calls to both the retrieve endpoint and the messages endpoint end in 404. The arrangement is zero data retention, abbreviated ZDR. The session endpoints involved are limited to Claude Enterprise organizations.